A 24% drop in input tokens on agentic search benchmarks, paired with a higher score, is the result Anthropic documents for one Claude Platform feature. The saving comes from where the tool calls happen. Claude issues several of them from code, the code filters what comes back, and the context receives just that filtered output. The feature that works this way is programmatic tool calling.